**Handling a member's role when reading an organization's user list from the Claude API**

Code that branches on a member's position in an organization has nine possible strings to cover. They are `user`, `developer`, `billing`, `admin`, `claude_code_user`, `owner`, `primary_owner`, `membership_admin` and `managed`. Each member record carries one of them. The value is found in the `role` field, whose type is named `OrganizationRole`, on every `OrganizationUser` object that List Users (`GET /v1/organizations/users`) returns.